A museum's collections team runs cataloguing agents, and their administrator added a rule requiring a particular field in whatever the agents present to the login server. Nothing has failed since, so he can't tell whether the rule is being applied.

On self-hosted Claude Managed Agents, Keycloak doesn't check the `typ` of a workload authorization grant. A client profile takes its place: its `jwt-claim-enforcer` executor limits the claim `platform`, which only grants carry, to `managed_agents`.

To test the rule, replace the executor's claim name with one that grants lack, such as `platform_test`. Have the test agent call an MCP tool in a new session, using a vault credential with every scope. The session's deployment log must have an `answer` of `invalid_request`. Then set the name back to `platform` and confirm that the same call works in a new session. Do this while no agent works, because the change can stop any agent.